# Troubleshooting: Claude Code's managed settings are missing or wrong (Claude for Government)

On Claude for Government, where Claude Code is in early access, administrators deploy managed settings that send the command-line tool to the agency's gateway. Five symptoms point to those settings.

**claude.ai and Claude Console sign-in appear.** The **Cloud gateway** screen should be shown instead, so the settings probably never reached Claude Code. Possible reasons are a wrong path, a misspelled key, a Windows value stored under `HKEY_CURRENT_USER` or given another name, or a copy of Claude Code that was already running. Verify the location for the operating system, then exit Claude Code and restart it.

**`Unable to connect to Anthropic services`.** When this appears at first start, ahead of any sign-in screen, `forceLoginMethod` and `forceLoginGatewayUrl` did not arrive from a system-level location. Check where they were placed and start Claude Code again.

**`Gateway login is required by your organization's policy`.** The **Cloud gateway** screen shows this when `forceLoginGatewayUrl` is absent or empty. Put the gateway address in the same managed settings and restart.

**`Could not resolve gateway host`, or another connection error for the displayed address.** Either `forceLoginGatewayUrl` holds something other than the gateway address, or the device has no route to it. Fix the address or restore HTTPS access on port 443, then restart.

**`claude doctor` reports auto-updates as enabled.** If you ran it before sign-in on the standard installer or an npm install, the `env` block did not arrive. Compare what you deployed against the sample managed settings and restart Claude Code.

The system-level file locations are:

```text
macOS:   /Library/Application Support/ClaudeCode/managed-settings.json
Windows: C:\Program Files\ClaudeCode\managed-settings.json
Linux:   /etc/claude-code/managed-settings.json
```